**Ready-made answers for everyday asks**

A request to Claude for a recipe can come back with a cooking mode that goes step by step. A question about places can come back on a map, an email draft can arrive ready to send from the person's email, and the weather has its own prepared format as well. These ready-made responses are called cards, and besides the ones Claude provides, more come from the apps a person has connected.